**Q: The Code with Claude session "Getting more out of the Claude Platform": does it actually demo prompt caching?**

According to its description on claude.com, it does. The session uses live demos, and the description tells viewers that through them "you'll see what great prompt caching looks like." Prompt caching is the first of the Claude Platform capabilities that the description names, in a session whose stated aims are to cut cost, manage context and boost intelligence. The other capabilities listed after it are tool search, programmatic tool calling, compaction and the advisor strategy. A recording of the session is listed on claude.com.